`anthropic.BetaManagedAgentsMCPOAuthCreateParams` is the Go SDK struct that describes an MCP OAuth credential when it is added to a Claude Managed Agents vault (a credential store). It has `MCPServerURL`, the address of the MCP server; `AccessToken`; `ExpiresAt`, a time wrapped in `anthropic.Time(...)`; and `Refresh`, a nested block of token refresh settings. A pointer to the struct fills the `OfMCPOAuth` field of the credential's `Auth` union. In the example, `refresh` is an `anthropic.BetaManagedAgentsMCPOAuthRefreshParams` value.

```go
oauth := &anthropic.BetaManagedAgentsMCPOAuthCreateParams{
    MCPServerURL: "https://mcp.slack.com/mcp",
    AccessToken:  "xoxp-...",
    ExpiresAt:    anthropic.Time(time.Date(2026, time.April, 15, 0, 0, 0, 0, time.UTC)),
    Refresh:      refresh,
}
```